**Terse ask:** Full list of file operations for Claude Managed Agents? SDK names, please.

**Expert:** The Files API has five, and the TypeScript SDK groups all of them under the beta namespace `client.beta.files`:

| Method | HTTP request | Purpose |
| --- | --- | --- |
| `upload` | `POST /v1/files` | Send a file up for use as a session resource |
| `list` | `GET /v1/files?scope_id=...` | List files |
| `retrieveMetadata` | `GET /v1/files/{id}` | Read a file's metadata |
| `download` | `GET /v1/files/{id}/content` | Fetch the file's content |
| `delete` | `DELETE /v1/files/{id}` | Remove a file |

Together they cover both directions: inputs that you supply to a session, and files that the agent writes to `/mnt/session/outputs/`. To see only one session's outputs, call `list` with `scope_id` and `betas: ["managed-agents-2026-04-01"]`. Without `scope_id`, it returns all files uploaded to the account.